**Reverse proxies and load balancers in front of an MCP server**

A reverse proxy or load balancer supplies the HTTPS that clients need in order to reach a deployed, OAuth-protected Model Context Protocol (MCP) server that itself serves plain HTTP. It must terminate TLS and keep the original `Host` header. When the proxy is on the same machine as the MCP server, leave the server listening on localhost and change nothing but the hosts and origins it accepts.